# Migration log: retiring a 10,000-token thinking budget

**Entry 1.** Our Python job calls the Claude API with extended thinking, where we fix the thinking budget ourselves:

```python
client = anthropic.Anthropic()

client.messages.create(
    model="claude-opus-4-6",
    max_tokens=16000,
    thinking={"type": "enabled", "budget_tokens": 10000},
    messages=[{"role": "user", "content": "..."}],
)
```

Claude Opus 4.6 still accepts this, as do Claude Sonnet 4.6 and Claude Mythos Preview, but the mode is deprecated on the Claude 4.6 models.

**Entry 2.** Changing only the model name will not work. Claude 4.7 and later models return a 400 error when `budget_tokens` is present. Our separate job on a Claude 4.5 model stays as it is, since Claude 4.5 and earlier support nothing but extended thinking.

**Entry 3.** The new call uses adaptive thinking, in which Claude decides how much to reason, on Claude Opus 5.6. `max_tokens` is unchanged:

```python
client = anthropic.Anthropic()

client.messages.create(
    model="claude-opus-5-6",
    max_tokens=16000,
    thinking={"type": "adaptive"},
    output_config={"effort": "high"},
    messages=[{"role": "user", "content": "..."}],
)
```

**Entry 4.** A teammate asked whether 10,000 tokens "equals" `high`. The budget should not be converted into a level, and `high` here is just an example value. We will start from Anthropic's recommended effort levels and pick one after comparing them on our evaluation set.

**Entry 5.** Note for teams on other Anthropic SDKs: Java and PHP write `budgetTokens`, `outputConfig.effort` and `maxTokens`. C# and Go write `Thinking`, `BudgetTokens`, `OutputConfig.Effort` and `MaxTokens`.